# Self-test: four cases about text that moves through a session

Each case concerns Claude Managed Agents (beta). `web_fetch` opens only URLs that reached the session through an accepted source, and `auto` is the permission policy under which the server evaluates each tool call.

**Case 1.** In a multiagent session, one agent composes a URL on its own and sends it to a second agent. Can the second agent fetch it?

*No.* A URL from another agent opens only if it reached that agent through an accepted source, and Claude's own output is not one.

**Case 2.** The first agent instead passes the URL in a direct call to a custom tool named `save_note`, which your application runs and which echoes its input. Does that change the answer?

*Yes.* A directly called custom tool's result is an accepted source even though Claude authored the text. The exception is a result marked `is_error: true`.

**Case 3.** The session uses async tools, and a script calls `save_note` with a URL the script built. Is the echoed URL usable at once?

*Not yet.* Under async tools, custom tools are called from scripts and not directly. Claude must first read that the script has ended, then write the complete URL in a message or a later script. From then on it can count, echo or not, unless the result has `is_error: true`.

**Case 4.** A customer's words, relayed in a `user.message` event, ask the agent to run a tool set to `auto`. Whose request does the server see?

*Yours.* `auto` reads `user.message` text and a `user.define_outcome` description as your instruction, relayed text included. It can also read earlier tool results, so text that `save_note` returned can influence how a later call is evaluated.